A ferry operator's booking assistant has been live for a month, and the developer has been logging token counts into a database table so the operations lead can see spending. She wants to delete that code but doesn't know where the official numbers are.

Her assistant runs on Claude Platform on AWS, the Anthropic-operated Claude API that customers reach through an AWS account. For this offering, the Claude Console is the place to view usage, cost, and workspaces, and it also provides quota visibility and usage analytics. The way in matters: a Claude Platform on AWS customer signs in to the Claude Console through the AWS Console. She starts in the AWS Console, signs in to the Claude Console from there, and shows the operations lead the usage and cost views. Subscription and billing are handled elsewhere, in AWS Marketplace.